Marta maintains a list of coding tasks and the solutions that Claude on Amazon Bedrock wrote for them. She wants an AI reviewer to rate each solution but is unsure what to tell it.

A model grader, which uses another AI model to assess output, handles this. In Claude Academy's Claude with Amazon Bedrock course, the Python function `grade_by_model(test_case, output)` begins by building the evaluation prompt:

```python
def grade_by_model(test_case, output):
    # Create evaluation prompt
    eval_prompt = f"""
    You are an expert code reviewer. Evaluate this AI-generated solution.
    
    Task: {test_case["task"]}
    Solution: {output}
    
    Provide your evaluation as a structured JSON object with:
    - "strengths": An array of 1-3 key strengths
    - "weaknesses": An array of 1-3 key areas for improvement  
    - "reasoning": A concise explanation of your assessment
    - "score": A number between 1-10
    """
```

The prompt casts the model as an expert code reviewer and inserts both the task from `test_case["task"]` and the output as the solution. It then requests four JSON fields: one to three strengths, one to three weaknesses, concise reasoning and a score between 1 and 10.